**Q: All my MCP servers are already set up in Cursor and Claude Desktop. Please tell me I don't have to retype them as JSON for the MCP Inspector.**

You don't have to hand-write them. The MCP Inspector's web client, which is the client `mcp-inspector` starts by default, offers three kinds of import:

- an existing client config from Claude Desktop, Cursor, Cline or VS Code;
- a registry `server.json`;
- a server from its Server Card.

These imports replace writing entries by hand in the catalog, the Inspector's own writable server list, which lives by default at `~/.mcp-inspector/mcp.json`. Both of your apps are supported, so the client config import covers your case.